Connector sign-up through **Continue with Claude**, part of Sign in with Claude (beta), doesn't reach everyone. The dialog box that offers it while a person adds a connector in Claude is never shown to some people. Members of Claude Enterprise organizations are one such group, and people on the Claude mobile apps are another.